A request that uses the same small model both to perform a task and to advise on it won't work when that model is Claude Haiku 4.5. Invalid pairs get a `400 invalid_request_error` that names the pair. Choosing `claude-sonnet-4-6` or `claude-haiku-5-5` as the advising model gives a supported combination. This pairing rule belongs to the advisor tool, a beta Claude Platform feature in which an executor model consults an advisor model, and whose advisor list for Claude Haiku 4.5 omits Claude Haiku 4.5.